**Self-test: pick the Claude Platform endpoint**

Cover each answer and name the method and path first.

**1. A skill named by `skill_abc123` has been revised, and you want to publish the revision under the same ID.**
Call CreateVersion in the Claude Skills API: `POST /v1/skills/skill_abc123/versions`. Posting to `/v1/skills` would be CreateSkill, which produces a new skill.

**2. You are sketching a client class for the Skills API. How many resource levels does it model, and with which verbs?**
It models two. One is the skill, rooted at `/v1/skills`, and the other is the skill's version, rooted at `/v1/skills/{skill_id}/versions`. Each level needs create, list, get and delete.

**3. Your code requested `GET /v1/files/{file_id}` from the Claude Files API and got a description of the file.**
That path is GetFile, which returns metadata. To obtain the contents, use DownloadFile at `GET /v1/files/{file_id}/content`.

**4. You hold a `memver_` ID from a Claude Managed Agents memory store and want everything that the memory said at that point.**
The ID names a memory version, a snapshot of one change. GetMemoryVersion, `GET /v1/memory_stores/{memory_store_id}/memory_versions/{version_id}`, returns the list endpoint's fields with the full `content` added.

**5. Which of these requests needs a beta header?**
The fourth does. Memory store endpoints use `anthropic-beta: agent-memory-2026-07-22`, and sending `managed-agents-2026-04-01` alongside it returns a 400. The Files and Skills APIs have left beta and need none.